An application that has been sending Messages API requests with thinking off, so that Claude skips reasoning before answering, needs a change when it migrates to a model that always thinks. The off setting has to go, since it fails on such a model. Starting at `low` effort is the advised replacement when the destination is Claude Sonnet 5.6, which offers no way to switch thinking off.